**Recognizing that Claude wants to pause for a slow tool**

An application using async tools on the Claude Messages API sees a request to pause in the usual tool-call form. The response stops with `stop_reason` `tool_use`, and the block's name identifies the wait tool:

```json
{ "type": "tool_use", "id": "toolu_02", "name": "wait", "input": { "timeout_seconds": 120 } }
```

Here Claude has limited this single wait to 120 seconds. The API measures no timeout, so applying the limit falls to your code. Claude may also omit the value, since `timeout_seconds` is an optional input.